`SubQuestion_Query_Engine` is the third notebook listed in the `third_party/LlamaIndex` folder of the Claude Cookbooks, Anthropic's `anthropics/claude-cookbooks` repository. It shows how to use LlamaIndex's `SubQuestionQueryEngine` to answer complex user queries that span multiple documents. LlamaIndex is a data framework for LLM-based applications that benefit from context augmentation, and the folder collects six cookbooks for building LLM applications with it and Anthropic.